When the app's user becomes host or co-host in the middle of a Zoom meeting, the Windows Meeting SDK example from the partner-built Zoom plugin tries to start local recording. The new role does not skip the permission check, because the attempt goes through `attemptToStartRecording()`, which contains this guard:

```cpp
if (!canStartRecording()) {
    return;  // Permission request will trigger callback when granted
}
```

Two handlers make that call, one for each role: `onIsHost()` for a new host and `onIsCoHost()` for a new co-host.